The makers of an event-planning assistant that posts to Slack channels got a renewal token along with each user's access token, and have been keeping it in a side table. Claude Managed Agents lets those renewal details sit with the credential itself, in a vault (the store for MCP server logins). In the Go SDK's beta namespace, an MCP OAuth credential has a `Refresh` field of this type:

```go
refresh := anthropic.BetaManagedAgentsMCPOAuthRefreshParams{
    TokenEndpoint: "https://slack.com/api/oauth.v2.access",
    ClientID:      "1234567890.0987654321",
    Scope:         anthropic.String("channels:read chat:write"),
    RefreshToken:  "xoxe-1-...",
    TokenEndpointAuth: anthropic.BetaManagedAgentsMCPOAuthRefreshParamsTokenEndpointAuthUnion{
        OfClientSecretPost: &anthropic.BetaManagedAgentsTokenEndpointAuthPostParam{
            ClientSecret: "abc123...",
        },
    },
}
```

Three fields take bare strings: `TokenEndpoint`, `ClientID` and `RefreshToken`. `Scope` differs and needs `anthropic.String(...)`. `TokenEndpointAuth` carries the authentication for the token endpoint, in this case a client secret. The team assigns this value to `Refresh` in `BetaManagedAgentsMCPOAuthCreateParams`.